**Q: Is the `anthropic-version` header mandatory when I list spend limit increase requests? A teammate insists the call needs it. If I do send it, what value goes in?**

For this Claude API endpoint, `GET /v1/organizations/spend_limit_increase_requests`, the `anthropic-version` header is an optional string, so your teammate is mistaken about it being required. The API reference example does include it, with the value `2026-10-21`:

```bash
curl https://api.anthropic.com/v1/organizations/spend_limit_increase_requests \
    -H 'anthropic-version: 2026-10-21' \
    -H "Authorization: Bearer $ANTHROPIC_API_KEY"
```

To match that example, send `anthropic-version: 2026-10-21`. The other header in the command, `Authorization`, carries the API key as a bearer token.